**Which computer use version string for Haiku 5.5? We deploy on both the Claude API and Bedrock.**

Use `computer_toolset_20260801`. When a computer use integration moves to Claude Haiku 5.5, the `computer_20250124` tool is replaced by that toolset, and the step applies to every starting Haiku model.

Amazon Bedrock gives you one more choice: `computer_20251124` also works there with Claude Haiku 5.5. That allowance is stated for Bedrock only, so don't carry it over to your Claude API deployment.

| Where you call Claude Haiku 5.5 | Replace `computer_20250124` with |
| --- | --- |
| Claude API | `computer_toolset_20260801` |
| Amazon Bedrock | `computer_toolset_20260801` or `computer_20251124` |

With two deployments, the toolset lets you keep one version string for both.